**`programs.efs.status` does not guarantee every feature**

`programs.efs.status` (`Programs.Efs.Status` in C# and Go) is the overall Enterprise Frontier Safeguards (EFS) status on a customer's Claude Platform user profile. It can stay `active` while an individual feature becomes `inactive`. The overall value alone therefore doesn't show that a given feature, such as `cmek` or `storage`, is usable. That feature's own `status` under `programs.efs.features` reports whether the approval covers it.